Teams that add outside skills or plugins through Claude, Claude Cowork, or an Enterprise plugin marketplace can have those items checked for malicious content on upload or edit. The plan matters here, because the check is offered on Enterprise plans. The feature that covers these three surfaces is named skill and plugin scanning.